**Switching bash tool versions without changing optional settings**

A developer who moves a bash tool entry from one version to the other in the beta Claude Messages API finds an identical list of optional fields on both sides. Two of them are booleans (`strict` and `defer_loading`), two are arrays (`input_examples`, which holds maps, and `allowed_callers`), and one, `cache_control`, may be null. This set applies equally to `bash_20241022` and to `bash_20250124`, the two bash definitions that use `name: "bash"`.

```json
{
  "type": "bash_20241022",
  "name": "bash",
  "cache_control": null,
  "strict": false
}
```